**Structured outputs schema rules (Claude API)**

"Schema rules" names the set of requirements that applies to any JSON schema sent with Claude's structured outputs, the stable Claude API feature that makes a response follow a schema supplied in the request. Four topics fall under them: the JSON Schema features that are supported, property order, complexity limits, and schema compilation. They matter for a raw schema passed in `output_config.format`, whether it was loaded from a file, taken from an OpenAPI spec, or built by code at runtime. Using an unsupported feature causes the request to return a 400 error.